A senior engineer at an online pet-supply store is wary of sample projects that turn out to be half finished. He wants to see the thing work before his team writes a line of code.

The repository for Anthropic's commerce agent blueprint holds complete, working implementations of two agents: a shopping agent for customers and a merchant agent for people running the store. A self-guided demo shows them running, so he can evaluate both first.

If he goes ahead, he has three ways to build them: the Messages API, the Agent SDK, or Claude Managed Agents, which is in beta. After that, Anthropic suggests working with Claude Code to customize the agents to the company's catalogs, policies, brand and more. For his store, that means adapting them to its own product list and return rules.